**Returning a Python dict from a tool to Claude**

When a tool function produces a dict, two things happen before it goes back to the Claude API. The dict is turned into a JSON string using `json.dumps`, and it is labeled with the identifier of the call it responds to, taken from the `id` of the `tool_use` block in the response. The string goes in `content`, the identifier goes in `tool_use_id`, and the structure holding them is a `tool_result` block. This Python SDK example answers a call from `claude-opus-5-6`, where `run_tool` is your executor and `messages` is the history.

```python
result = run_tool(tool_use.name, tool_use.input)

messages.append({"role": "assistant", "content": response.content})
messages.append(
    {
        "role": "user",
        "content": [
            {
                "type": "tool_result",
                "tool_use_id": tool_use.id,
                "content": json.dumps(result),
            }
        ],
    }
)
```